The Channels tab, found under Claude's access in the Claude Tag admin console, lists an organization's scopes. A scope is a level at which Claude Tag, Claude working in Slack channels, is configured, and every scope has a page of its own. The list has three levels. `Slack` is at the top and serves as the organization-wide root. Each paired Slack workspace comes beneath it, and the channels of a workspace appear underneath that workspace.